Before a remote training day, network administrator Piotr runs the company's connection test from a branch office. It starts, and the results never arrive in the time he expected.

The test is the Zoom Probe SDK's network diagnostic, begun with `startToDiagnose`, which should end by returning a final report. For the case where the report does not come back in the expected duration, the Zoom plugin's troubleshooting guide in Anthropic's knowledge-work-plugins repository gives three checks:

- The `probeDuration` and `connectTimeout` values are reasonable.
- The domain and the optional JS/WASM URLs are reachable.
- Browser or network policies do not block the probing paths.

These checks cover both the app's configuration and the environment it runs in. Piotr asks the developer to review the two values, and he tests from the branch office whether the domain and any JS/WASM URLs are reachable and whether a policy blocks the probing paths.